**Walkthrough: computing a latency percentile from eval results in Python**

When an eval hill-climb on a Claude-powered app targets latency, configurations are compared at a chosen percentile. The loop's report cannot supply it, because its latency column is a mean. The per-task rows in `results.jsonl` can, through their `latency_s` values.

```python
import json
import math

def latency_percentile(path, pct):
    with open(path) as f:
        values = sorted(
            json.loads(line)["latency_s"] for line in f if line.strip()
        )
    rank = max(1, math.ceil(pct / 100 * len(values)))
    return values[rank - 1]

print(latency_percentile("results.jsonl", 90))
```

The function uses the nearest-rank method, and the 90 stands in for whichever percentile the project chose. Its output is only meaningful if three things are true of the data.

**`latency_s` holds the right wait.** If the target is time to finish, each row records the seconds for the whole task. If the target is a first-token metric, each row records the value from the task's first call.

**Retries are accounted for.** The runner scaffold's `latency_s` excludes both the time spent waiting between retries and the attempts that failed. Where retries may be part of the slow tail, record them separately, since this percentile will not reflect them.

**There are enough passes.** The configuration you decide to keep needs three full passes over the eval. The baseline on the other side of the comparison also needs three.